`skills/oauth/references/granular-scopes.md` is a reference file in the oauth skill of the Zoom plugin, a partner-built Claude plugin kept in Anthropic's knowledge-work-plugins GitHub repository. The file, titled "Granular OAuth Scopes", pairs each Zoom API endpoint with the granular OAuth scopes listed for it, using tables grouped by product area. It names Zoom's developer documentation at developers.zoom.us/docs/integrations/oauth-scopes-granular as the origin of its content.